**I'm just starting on a Zoom chat bot. Is there a short list of the webhook events I should plan for?**

Yes. The partner-built Zoom plugin in Anthropic's knowledge-work-plugins GitHub repository has a Team Chat skill, and that skill includes a webhook events reference for the Zoom Chatbot API. It names five common event types that a bot's handler will deal with:

- `bot_notification`
- `interactive_message_actions`
- `chat_message.submit`
- `bot_installed`
- `app_deauthorized`

The first three come from things a user does: messaging the bot or triggering a command, clicking a button, and submitting a form. The last two cover the bot being added to an account and the bot being removed or the app deauthorized. The reference calls these five "common" event types.